**Q: I'm a developer and I use Claude Code through my personal Claude Pro account. I assumed a coding tool would fall under Anthropic's business rules for data deletion. Which set applies to me?**

The consumer rules apply to you. Anthropic's consumer policy on deleting data sent via Claude covers products such as Claude Free, Pro and Max, and it also covers accounts on those plans when they use Claude Code. Running Claude Code from a Pro account is therefore within its scope.

Under that policy, a conversation you delete leaves your conversation history immediately and is automatically deleted from Anthropic's back-end within 30 days, subject to the Privacy Policy's retention periods and the exceptions for policy enforcement and legal requirements. Commercial products such as Claude for Work and the Anthropic API have separate documentation on deletion.